Before trusting a documentation search tool for answers about the Claude API, an agent should check which MCP server supplies it. Other servers can also have a tool named `search_docs`, and theirs do not belong to the Claude Platform docs MCP server. In Claude Code the check can be made on the full tool name, which begins with `mcp__` followed by the server's name. In `mcp__claude-platform-docs__search_docs`, the server part is `claude-platform-docs`. It passes the test because the rule requires the server name to contain `claude-platform`.